An explanation fitted to what a learner already knows is the aim of the prompt that a concept-map playground generates. The text names the codebase or domain, lists the nodes marked known, fuzzy and unknown, and expresses the edges in natural language. It goes on to ask that the fuzzy and unknown concepts be explained with a focus on those relationships, building on existing knowledge and using concrete code references. This targeted learning request is specified by the concept-map template of the playground skill in Anthropic's Playground plugin.